Choosing how Claude may use tools from the very start of a Claude Agent SDK query is done in the options passed to `query()`. The examples below pick `default`, one of the supported permission modes. In TypeScript, with `@anthropic-ai/claude-agent-sdk`, the field is `permissionMode`; in Python, with `claude_agent_sdk`, it is the `permission_mode` argument of `ClaudeAgentOptions`.

```typescript
import { query } from "@anthropic-ai/claude-agent-sdk";

async function main() {
  for await (const message of query({
    prompt: "Clean up this module",
    options: { permissionMode: "default" }
  })) {
    if ("result" in message) {
      console.log(message.result);
    }
  }
}

main();
```

```python
from claude_agent_sdk import query, ClaudeAgentOptions

messages = query(
    prompt="Clean up this module",
    options=ClaudeAgentOptions(permission_mode="default"),
)
```